Marta has just taken over a platform team's cloud setup from a colleague who moved to another project. The team uses Claude on Google Cloud's Agent Platform, and before she touches anything she wants to see which encryption keys and storage buckets one user profile has, and how each region stands.

The beta Claude API answers this with an endpoint named "Get Google-Managed Data Controls". It returns the profile's encryption keys and storage buckets for Claude on Google Cloud's Agent Platform, along with each region's status, which is the overview that Marta is after.

```
GET /v1/user_profiles/{user_profile_id}/providers/google/data_controls
```

She replaces the path parameter `{user_profile_id}` with the ID of the profile that she is checking. If she later decides to change a setting, the same path accepts a `POST` request, named "Update Google-Managed Data Controls".